The tres-cost-basis skill in the TRES Finance plugin for Claude Code sets an order for reporting financial issues, the problems detected during cost basis calculation. Claude is to group them by severity, present HIGH issues first, and summarize LOW issues as a count instead of listing each one. The skill notes that the most common pattern is a handful of HIGH severity `missing_fiat` issues alongside many LOW severity `result_was_rounded` issues.